The build container for a language-learning app is kept deliberately small. A step in its pipeline calls the Claude API and needs one field from the response for the next command, and so far the team has installed `jq` in the image purely to pick that value out.

With the Anthropic CLI (`ant`), the extra tool is unnecessary. `ant` is Anthropic's shell client for the Claude API, and its `--transform` flag extracts fields from a response. The flag takes a GJSON path, an expression that points at the wanted part of the JSON. The developer adds `--transform` and the path to the `ant` command and gets the field without piping to another program. The expression has to be written as a GJSON path, so the team rewrites its old `jq` filter in that syntax before dropping `jq` from the image.